**The `ant` CLI and version-controlled resources**

The Anthropic CLI is the command-line tool for Claude Platform, and it is invoked as `ant`. Every resource of the Claude API appears in it as a subcommand, so work on any of those resources can be done from a terminal.

One command matters most for teams that keep their configuration in a repository. `ant apply` is the recommended way to hold six kinds of resource as version-controlled files: agents, environments, skills, memory stores, vaults and deployments. A team that follows this route describes each resource in a file, and changes to that file are tracked like changes to code.

The files follow a layout that is defined per resource kind. `ant apply` infers which kind a given file describes, and one file can refer to another by path. The command also uses a lock file named `claude-lock.json`. For automated pipelines, `ant apply` has a documented CI setup, so the same files can be applied from continuous integration as well as from a developer's machine.

Six flags are available on the command:

- `--dry-run`
- `--yes`
- `--force`
- `--prune`
- `--upgrade`
- `--lock-file`

An invocation with one of them looks like this:

```
ant apply --dry-run
```

A developer who asks how to keep Managed Agents definitions in Git can therefore be pointed to `ant apply` first. The resources become files, the CLI works out each file's kind, and `claude-lock.json` is the lock file involved.